**How to make a path-scoped Claude Code skill activate in a sibling git worktree**

A Claude Code skill that sets the `paths` frontmatter field activates for files that match its patterns. Normally those patterns are relative to your primary working directory, and the files Claude reads, edits, or writes need to be inside that directory. Files in a sibling git worktree therefore need one extra step.

**Pick one of three routes**

- Start Claude Code in the worktree.
- Move the running session to the worktree with `/cd`.
- Add the worktree with `/add-dir`, and then also ask Claude to `cd` there.

**Know which directory to check the patterns against**

If the skill stays inactive, compare its patterns with the primary working directory. Compare them with Claude's current directory instead in these cases:

- A subagent from the Agent tool or from a workflow is working on the files.
- You are outside a Git repository.
- Claude ran `cd` into a directory you added outside your primary one, or into a nested repository or worktree.

**Fall back to direct invocation**

A user-invocable skill that isn't triggering can be invoked by typing `/skill-name`. When that command isn't recognized either, check whether Claude Code refused the skill's name.